**Can a custom tool be called `screenshot` next to Claude's browser toolset?**

Yes. Overlap with a member name of the browser use tool (`browser_toolset_20260801`) is allowed on the Claude API, both for your own tools and for members of the computer toolset. The name you cannot give another `tools` entry is `browser`, and a second browser toolset entry in the same request is not permitted either. When two tools are both called `screenshot`, your application tells the calls apart by reading `toolset_name`, which is `"browser"` for the browser member.